**Finding the generator's pure output in the Anthropic Python SDK**

Generated files in anthropic-sdk-python have custom code mixed in, so it helps to have a version that contains only what the generator wrote. The git history points to one. Running the command below returns the most recent SHA of generator output that is free of custom code:

```sh
git log -1 --grep='Stainless-Generated-From' --format='%(trailers:key=Stainless-Generated-From,valueonly)'
```

It works because generator commits, unlike hand-written ones, always carry that SHA in a trailer of the form `Stainless-Generated-From: <sha>`.